**Decision guide: which control limits cost in the unified Claude experience?**

The new unified Claude experience, offered on Enterprise plans as Chat and Cowork unified, begins each conversation as a chat and continues in a cloud sandbox when a task needs agentic work such as running code. Pricing stays usage-based. Three controls shape what members spend, and each answers a different need.

**You want a ceiling on spend.** Use spend limits. The spend controls your organization has today carry over, and a limit can target the whole organization, a group, or an individual member.

**You want to decide which models are available.** Use the model allowlist. The allowlist you set governs both halves of the unified experience, the chat and the agentic work.

**You want lower-cost models and a low-effort start in this product only.** Use Efficient mode. While it is on, members are restricted to Sonnet and Haiku models inside the unified experience, and each new session opens on Claude Sonnet 5.5 at low effort. It leaves other products untouched. The default is not fixed: Anthropic may change the default model and effort level as lower-cost models become available, to keep the best balance of performance and cost.

**Choosing the scope of Efficient mode.** Owners have two places to switch it on:

| Who should be covered | Where an owner turns it on |
|---|---|
| Everyone in the organization | The Models page |
| Particular custom roles | The Models tab of each role |

An owner who wants Efficient mode for one custom role, for example, opens that role's Models tab instead of the Models page.